**Q: I figured the whole agent setup is locked to one model. Do my sub-agents have to run on whatever the main agent uses?**

They don't. The Claude Agent SDK lets you set different models for sub-agents and for the main agent. A sub-agent is a worker you define with `AgentDefinition`, which the main agent invokes through the `Task` tool. Anthropic's Python Agent SDK workshop already mixes models: its default model is `claude-sonnet-4-6`, while its starter sub-agent configs all use `"haiku"`. The workshop describes `claude-haiku-4-5` as the fastest of the three models it lists and as a good choice for sub-agents.